**Adjusting rules and folders without stopping Claude**

Ten minutes into a long test-fixing turn, Devon noticed that Claude Code kept asking to run the same harmless command and also needed a shared library in a sibling folder. His habit was to interrupt, fix the setup and re-explain the job.

Claude Code 2.1.234 (August 17, 2026) removed the need to interrupt. It allowed `/permissions` to be opened while Claude is working, with rule changes applying to the rest of the current turn. It also allowed `/add-dir <path>` during work, so Devon can type:

```
/add-dir ../shared-lib
```

The same release let the `/add-dir`, `/autocompact`, `/theme`, `/help`, `/config` and `/advisor` dialogs open mid-turn in the fullscreen TUI, Claude Code's fullscreen terminal interface.